# Claude Sonnet 5 on a Timeline

Several dates surround Claude Sonnet 5, and each answers a different question.

**January 2026: what the model knows.** Two cutoffs fall in this month. One is the training data cutoff. The other is the reliable knowledge cutoff, the date through which a model's knowledge is most extensive and reliable. For Claude Sonnet 5 they coincide. An application that deals with later events can place the material in the request: Claude Sonnet 5 accepts text and images, replies in text only, and has a context window of 1M tokens.

**June 2026: two newer cutoffs.** The reliable knowledge of Claude Fable 5.2 and Claude Haiku 5.5 runs to this month.

**June 30, 2026: release.** Claude Sonnet 5 was released on this day, several months after its cutoff.

**October 2026: the latest cutoffs.** Claude Opus 5.6 and Claude Sonnet 5.6 have reliable knowledge through this month. All four models in the current lineup therefore reach past January 2026.

**The present status: Active (legacy).** Claude Sonnet 5 still serves requests, but Claude Sonnet 5.6 is the current Sonnet model, and developers should consider migrating. The move keeps the 1M-token context window and the 128K max output. Two behaviors shift. Adaptive thinking, where the model chooses how much to think, goes from on by default to always on. The default of the `effort` parameter, which steers that thinking, falls from `high` to `medium`.

**June 30, 2027: the earliest possible retirement.** The commitment reads "not sooner than" this date. It marks a lower bound and does not announce a shutdown on that day.